`kyc-screener` and `month-end-closer` are two financial-analysis templates for Claude Managed Agents in Anthropic's `anthropics/financial-services` repository. The first parses onboarding documents, runs rules and flags gaps, using the leaf-worker subagents doc-reader, rules-engine and escalator. The second handles accruals, roll-forwards and variance commentary, using ledger-reader, rollforward and poster. Their steering events, the messages that direct each session, are respectively:

```
Screen onboarding packet <id>
Close <entity> for period <YYYY-MM>
```

In each template one worker has `Write`: escalator in `kyc-screener` and poster in `month-end-closer`.